**Can I assume a Claude dream is `canceled` once my cancel call comes back?**

Not always, so read the `status` field. A dream is an asynchronous job in the Claude API's Dreams API (research preview) that reorganizes a memory store, and you stop one with `POST /v1/dreams/{dream_id}/cancel`. The response normally shows `status` as `canceled`. The exception is a dream that reached `completed` or `failed` first: in that case the response does not show `canceled`. Because the job runs asynchronously, it can finish or fail before your cancellation takes hold. Code that records the outcome should look at what the API returned instead of marking the dream as canceled unconditionally.